While scouting deals, a private equity associate decides he wants a picture of the rivals in a market, but he hasn't settled on whether to name one target business or the whole sector. He runs the `competitive-analysis` command from the financial-analysis plugin in Anthropic's anthropics/financial-services repository and leaves the argument empty.

The command covers this case. It tells Claude to load the `competitive-analysis` skill and build a competitive landscape analysis for the specified company or industry, and it says what to do about the subject:

```
If a company/industry is provided as an argument, use it. Otherwise ask the user what they want to analyze.
```

With nothing supplied, Claude is instructed to ask him what he wants to analyze. Had he typed a company or an industry after the command, the instruction would be to use that as the subject of the analysis.